**Q: How does Claude know its way around Monta when I ask a general question, say about wallets or price groups? Is there a part of the Monta plugin that handles that?**

There is: the `monta-api` skill. Within the Monta plugin for Claude, which operates EV charging infrastructure through the Monta API, this skill holds the core knowledge for working with that API through the Monta MCP tools. Its description says to use it whenever a user asks about Monta, EV charge points, chargers, charging sessions, sites, teams, wallets or price groups. It is one of four skills in the plugin, alongside `monta-charger-troubleshooting`, `monta-charging-operations` and `setup`.